Years of acquisitions left a ferry operator with services in half a dozen languages: timetables, onboard catering, crew rosters and more. To give them all Claude through AWS credentials, an engineer proposes one small proxy that signs requests on everyone's behalf, assuming only one language has a suitable client.

Claude Platform on AWS, the Anthropic-operated service with AWS IAM access and AWS Marketplace billing, has SDK clients in eight languages: Python, TypeScript, Go, C#, Java, Ruby, PHP and Rust. Each ferry service written in one of them can construct its own client, for example `AnthropicAWS()` in Python or `new AnthropicAwsClient()` in C#.

Shell scripts are covered by the `ant` CLI, which has no client to construct. Once `AWS_REGION` and `ANTHROPIC_AWS_WORKSPACE_ID` are set, its commands other than `ant beta:worker` go to Claude Platform on AWS. The SDK clients need the same two values.